**A name from last month's read may be checked as new**

A repository name that you saved from an older read of a Claude Tag Bundle gets no credit for having been listed once. If today's read of that list doesn't return it, it faces the checks for new entries: a connected GitHub organization and, for a one-repository entry, a GitHub App that reaches it. Shrinking `acme/*` to `acme/api` triggers those checks too. The term for such an entry is an added entry, as used by Update Bundle Repositories in the Claude Tag API (beta, Claude Enterprise organizations only).